Where should each instruction live? A developer building a helper for a fishing tackle app is stuck on that question. Some guidance matters only when a shopper plans a trip or asks about a return, while other rules matter in nearly every reply.

The shopping agent in Claude for commerce, an open-source reference blueprint, splits its instructions by how often they are needed. Five skills load on demand, and they cover these areas:

* Search and discovery
* Purchase research
* Planning toward a goal
* Customer care
* Memory and personalization

Rules needed on most turns stay out of the skills and sit in the system prompt. Grounding, cart and checkout semantics, and presentation are examples of such rules. The tackle developer can fork github.com/anthropics/commerce-agents and sort her own instructions along the same line.